**Pipeline filters in Attio for Claude: which ones?**

The Attio listing in the Claude marketplace names four: stage, funding round, role and location. Its exact wording is "Search and filter your pipeline by stage, funding round, role, or location." In practice, that description covers requests such as asking Claude for the entries in your Attio pipeline that sit at a particular stage, for companies at a given funding round, for people who hold a certain role, or for records in one location. The listing presents searching and filtering together, as part of working with the Attio CRM directly from Claude.